After moving to a fresh Debian machine, Lena copied over her Claude Code settings with `sandbox.enabled` set to `true`. Later she noticed Claude's shell commands writing to folders that the sandbox blocked on her old computer.

Enabling Bash sandboxing doesn't guarantee that it is running. The sandbox goes through a startup check, and if it fails, the default is that Claude's commands run unsandboxed. A missing bubblewrap, one of two programs the Linux sandbox uses, is one cause, and Lena had never installed it on the new machine.

On Debian or Ubuntu, she installs both programs and then restarts Claude Code:

```bash
sudo apt-get install bubblewrap socat
```

If she prefers that Claude Code not start at all when the check fails, she can set `sandbox.failIfUnavailable` to `true` in `~/.claude/settings.json`.